Hour-by-hour or minute-by-minute dollar figures aren't obtainable from Claude Platform's legacy cost reporting, which buckets spending by day (`1d`) and nothing finer. At that daily granularity, a Claude Console organization gets a breakdown at the service level, covering what it paid for token usage, web search and code execution. Priority Tier is left out because its billing model is different. The endpoint serving these breakdowns is `/v1/organizations/cost_report`, the Cost API within the legacy Usage and Cost API.